**I checked the transcript and the agent did nothing wrong. Where's the "ignore" option?**

*Self-hosted Claude Managed Agents. I can't spot any button for it in the risk detection findings.*

The action is called **Dismiss session**, and it sits in a menu. An agent's findings are grouped by session, so locate the row for the session that was flagged by mistake, open the ⋯ menu on that row, and click **Dismiss session**.

Be sure before you click, because a dismissal can't be undone. If you have any doubt, expand the finding, reread the evidence under **From the transcript**, or open an excerpt and click **Open session** to read the whole session first.